**Can my library ask Anthropic for RS256 tokens?**

*I set my OIDC library's signing algorithm to RS256, yet the Sign in with Claude ID tokens still show ES256 in the header's `alg`. Shouldn't the library setting tell Anthropic what to send?*

No. A setting in your library or service changes only what that library or service accepts. The single control over how Anthropic signs your app's ID tokens is **ID token signing algorithm**, on the app's **Settings** tab in the Claude Console. Until it is switched to RS256, Anthropic signs with ES256, whatever your library is configured to expect. If the library can verify ES256, set it to ES256. If it can't, an organization Admin needs to switch the app to RS256. Sign in with Claude is a Beta Service.